**Switching a GKE release and its dispatcher to `v1beta1`**

After a GKE cluster begins serving both Agent Sandbox API versions, three commands put a `cma-sandboxes` release of Claude Managed Agents sandboxes on `v1beta1`. The empty warm pool goes first, since the earlier controller's records on it would block a later upgrade. Before upgrading, update pinned digests or `image.tag`, and drop `gke.sandboxAPIVersion` if it was set. Use a Helm version outside 4.0.0 to 4.1.0: those delete objects whose API version changes, and the chart rejects them while `v1alpha1` and `v1beta1` are both served. A dispatcher restart ends the sequence, which is step 1 of the migration.

```sh
kubectl -n cma delete sandboxwarmpool cma-sandbox
helm upgrade cma oci://us-docker.pkg.dev/anthropic-public-registry/sandboxes/charts/cma-sandboxes --version <newer version> --namespace cma -f cma-values.yaml --wait
kubectl -n cma rollout restart deployment cma-dispatcher
```